**Worked example: five stories against a 4096-token limit (Claude API, Python SDK)**

Anthropic's Claude Cookbook has a notebook from May 8, 2024, titled "Sampling responses from Claude beyond the max tokens limit". It deliberately asks the legacy model Claude Haiku 4.5 for more text than the request allows. The `max_tokens` parameter sets the ceiling on output for one request, here 4096.

```python
import anthropic

client = anthropic.Anthropic()  # reads ANTHROPIC_API_KEY from the environment
MODEL_NAME = "claude-haiku-4-5"

prompt = """
Please write five stories. Each should be at least 1000 words. Number the words to make sure you don't lose track. Make each story about a different animal.
Put them in <story_1>, <story_2>, ... tags
"""

message = client.messages.create(
    model=MODEL_NAME,
    max_tokens=4096,
    messages=[{"role": "user", "content": prompt}],
)
print(message.stop_reason)
```

The printed value was `max_tokens`. Stories one through four each ended with a closing tag. Story five, about a toucan named Zico, broke off mid-sentence at "causing the rest of the flock", with no `</story_5>` after it. Truncation by the token limit can therefore leave an XML-tagged section unclosed.

To finish the story, the notebook repeated the prompt and added the partial text as a final assistant message, a technique called prefill:

```python
message2 = client.messages.create(
    model=MODEL_NAME,
    max_tokens=4096,
    messages=[
        {"role": "user", "content": prompt},
        {"role": "assistant", "content": message.content[0].text},
    ],
)
```

Claude Haiku 4.5 resumed inside the same sentence, with "to disperse in a whirlwind of vibrant colors."

This second request works only on `claude-haiku-4-5`. Claude Opus 5.5, Claude Sonnet 5.5, Claude Fable 5.1 and Claude Haiku 5.5 return a 400 when a request ends with an assistant message. On those models, a cut-off response is continued with a new user turn.